In exchange for a Contributor accepting terms that reach present and future Contributions alike, Anthropic accepts two limits on how it uses the work. It will not use Contributions contrary to the public benefit, and it will not use them inconsistently with its bylaws, meaning the bylaws in effect when the Contribution was made. This exchange appears in version 2.2 of the Individual Contributor License Agreement for the Claude for Financial Advisors project.